**Setting a Claude Tag Bundle's Plugins from the command line**

From a shell, a Claude Tag Bundle's Plugin list is set by posting JSON to the Bundle's `plugins` URL on `api.anthropic.com`:

```bash
curl https://api.anthropic.com/v1/organizations/claude_tag/bundles/$BUNDLE_ID/plugins \
    -H 'Content-Type: application/json' \
    -H 'anthropic-version: 2026-10-21' \
    -H 'anthropic-beta: experimental-claude-tag-2026-10-21' \
    -H "Authorization: Bearer $ANTHROPIC_API_KEY" \
    -d '{"plugin_ids": ["plugin_01JyHfbRkZvD1gW7oTqXc3Ne"]}'
```

`$BUNDLE_ID` holds the Bundle's `capp_` identifier and `$ANTHROPIC_API_KEY` holds the API key. The posted list overwrites the Bundle's previous one. This command invokes the Claude API's beta Update Bundle Plugins method.